A nonprofit's IT coordinator is drafting an announcement before he restricts Claude Desktop to the organization's own Claude Console accounts. Several long-time staff signed in on an early release and have only updated the app since. He wants to know whether the change will interrupt them.

It can, so the announcement should say so. Claude Desktop versions before 3.1623.0 created a personal API key in the Console organization when a user signed in with Claude Console, and an updated device keeps using that key. Once he sets `enforceConsoleSignInOrgList` to `true`, the key that makes Claude Desktop 5.11492.0 or later refuse organizations missing from `forceLoginOrgUUID`, the device stops using the old API key and its user has to sign in again.

Those users should pick an organization that `forceLoginOrgUUID` lists. The next sign-in creates no new key, and the app doesn't delete the old ones.